**Q: The title of SEP-2567 mentions explicit state handles. Are handles the mandatory part of the proposal?**

No. The normative content of SEP-2567, "Sessionless MCP via Explicit State Handles" (created 2026-03-11), is the removal of sessions from the Model Context Protocol. Its three points carry different weight:

1. Removing the session concept is the normative change.
2. Session-independent list endpoints (`tools/list`, `resources/list`, `prompts/list`) follow from that removal.
3. Explicit state handles, meaning identifiers returned by a creation tool and accepted by later calls, are guidance that fills the gap.

Handles are a tool-design pattern that the spec documents and recommends, in the same way it might document pagination or error-message conventions. The spec does not implement them.